`Write` and `Edit`, the standard tools of a Claude Agent SDK agent, are also how the agent saves auto memory. Auto memory is the folder `~/.claude/projects/<project>/memory/`, whose contents load into the system prompt at session start. The agent writes new memories there with these two tools, not with a dedicated memory tool, so `Write` and `Edit` must be enabled for it to save anything. This holds for both the Python and TypeScript SDKs.